An SMS gateway's onboarding bot glues each help article into one long string, such as "TITLE: ... URL: ... BODY: ...", and sends it to Claude as ordinary text. Its Go developer would prefer a structured form that keeps the link, heading and passage separate and lets the answer cite the passage.

The Claude API's `search_result` block, which passes the application's own retrieved text to Claude, fits this. In the Anthropic Go SDK it is an `anthropic.SearchResultBlockParam`, and an authentication article can fill it like this:

```go
article := &anthropic.SearchResultBlockParam{
    Source:    "https://docs.example.com/auth",
    Title:     "Authentication",
    Content:   []anthropic.TextBlockParam{{Text: "Send the API key in the Authorization header."}},
    Citations: anthropic.CitationsConfigParam{Enabled: anthropic.Bool(true)},
}
```

The URL lands in `Source`, the heading in `Title` and the passage in `Content`, while `Citations` turns citing on. Cited text is then returned on each response `TextBlock`'s `Citations`.